A support engineer at a tutoring startup gets a one-line message from a colleague: the live video lessons are broken. The message has no details, and she does not know which question to ask first.

The Zoom plugin covers this case. It is a partner-built Claude plugin for planning, building and debugging Zoom integrations, kept in the anthropics/knowledge-work-plugins GitHub repository. Its video-sdk skill includes a reference titled "Video SDK Triage Intake (What to Ask First)". The reference is meant for the moment when someone says "Video SDK isn't working" without enough context. It lists what to collect before diagnosing anything, starting with the platform and ending with logs.

The file is located at:

```
partner-built/zoom-plugin/skills/video-sdk/references/triage-intake.md
```